Claude Haiku 5.5 and four Sonnet models (Claude Sonnet 5.6, Claude Sonnet 5.5, Claude Sonnet 5 and Claude Sonnet 4.6) work with on-demand compaction on Claude Models on Google Cloud, whether Anthropic managed or Google managed, and on Microsoft Foundry (hosted on Anthropic). On-demand compaction is a beta feature of the Messages API. The application sends the conversation with the `compaction` parameter, and the model returns one `compaction` block holding a summary, which then replaces the summarized messages in later requests.